English and Spanish were the two languages fully live for phone calls on one Claude-powered home care platform when Anthropic published its case study, with more languages in development. The caller's language is detected directly from speech, as multilingual calls are handled natively. The platform is Zingage, which automates care coordination and other back-office operations for home care agencies.